A media holding company wants an hourly chart of Claude usage per project, broken down by model, across all of its publishers. The developer's requests with the parent company's key keep coming back as `400`.

In Claude Platform's Usage and Cost Analytics API (reports by project are in beta, header `analytics-usage-cost-2026-08-24`), a parent organization's key reports across child organizations but gets the narrowest grouping option. When that key groups by `claude_project_id`, the request must meet three conditions:

* `group_by[]` has no other dimension, such as `model`. The dimensions `cost_type` and `token_type` don't count as others.
* `time_bucket_width` is `1d` or not set.
* The range is at most 31 days.

The developer drops `model`, switches to daily buckets and sends `group_by[]=claude_project_id` for up to 31 days per request, adding `ending_at` if `time_bucket_width` is set. Every organization read must also have access to project tags.